**Organization and access page, and its Claude Console counterpart**

**Organization and access**, under **Organization settings** in claude.ai, shows the Anthropic organization ID. The Claude Console shows it on the Organization settings page at `https://platform.claude.com/settings/organization`. For customer-managed encryption keys (CMEK) with Google Cloud KMS, this ID is needed by whoever creates the key, and the part to use is the UUID with no `org_` prefix.